**Q: A teammate told me tools are basically free in terms of context, since they're "just configuration." Only the user and assistant text counts, right?**

No. On Claude Platform, tools take up room in the context window in two ways. The tool definitions, meaning the schemas that describe each tool to Claude, consume context. So do the `tool_result` blocks that carry each tool's output back into the conversation, and these accumulate turn by turn.

The effect matters most for long-running agents. An agent that has many tools starts with a heavy load of definitions, and an agent that takes many turns keeps piling up results. Either pattern can exhaust the available context before the task is complete.